The codebase search in Step 0 of `/claude-api hillclimb` precedes any work on a new eval runner. Its target is an existing runner or wrapper for the same eval that already persists what each case needs: the full transcript, `model`, `usage` (input, output and cache token counts) and the grade dict. Building something new for the Claude-powered app comes only after that search has been done.